**`workflow_run.error` and the lifecycle events around it**

`workflow_run.error` has two uses in Claude Managed Agents: the server reports an error of a workflow run, or it reports a start that it refused. The other events in the namespace describe progress. `workflow_run.created` announces a new run, `workflow_run.status_running` and `workflow_run.status_idle` give its current state, and `workflow_run.status_ended` closes it and carries `result`. Phases within the run are marked by `workflow_run.phase_started` and `workflow_run.phase_ended`.